AI Fluency for students, a Claude Academy course, teaches students to collaborate with AI effectively, efficiently, ethically, and safely, in both learning and career contexts. Its focus is not on shortcuts or prompt tricks. It develops lasting skills through the 4D Framework, which stands for Delegation, Description, Discernment, and Diligence.